**I'm new to the Anthropic TypeScript SDK. Is there a way to see everyone in my organization, look up one person, and edit them?**

Yes, the beta resource `client.beta.organization.users` covers all three jobs. In the calls below, `client` is your Anthropic SDK client.

```ts
// GET /v1/organizations/users
client.beta.organization.users.list({ ...params });

// GET /v1/organizations/users/{user_id}
client.beta.organization.users.retrieve(userID);

// POST /v1/organizations/users/{user_id}
client.beta.organization.users.update(userID, { ...params });
```

Listing gives you a `BetaOrganizationUsersPage`. Reading or changing one person gives you a `BetaOrganizationUser`. Note the difference in arguments: `retrieve` takes only the user ID, `update` takes the user ID followed by a params object, and `list` takes a params object with no ID.